Imagine that a code-review agent in Claude Managed Agents (beta) has finished its first turn, and the team then decides on a new naming convention that the agent should follow. Editing the session's configured `system` field is not an option, because that field cannot change once the session exists. The developer can still supply the convention as extra system-level context, appended between one turn and the next. The event that carries such context is `system.message`.